**We call Claude via Amazon Bedrock's bedrock-runtime. Is thinking stable there, or only on Anthropic's own API?**

It's stable there too. Thinking, the feature that lets Claude reason through a problem before answering, has stable status on each of these platforms:

- Claude API
- Amazon Bedrock
- Amazon Bedrock (bedrock-runtime)
- Claude Platform on AWS
- Claude Models on Google Cloud (Anthropic managed)
- Claude Models on Google Cloud (Google managed)
- Microsoft Foundry

On data handling, thinking is eligible for zero data retention (ZDR). That eligibility has an exception to keep in mind: restrictions apply to Covered Models.